**The `memory_store` entry in a Python session request**

A `memory_store` entry is a dictionary in the `resources` list passed to `client.beta.sessions.create` in the Python SDK. It connects a Claude Managed Agents session to an existing memory store (beta), a set of documents that survives across sessions. `memory_store_id` takes the store's `memstore_...` ID, `access` sets the mode, and the optional `instructions` string guides the agent.

```python
session = client.beta.sessions.create(
    agent=agent.id,
    environment_id=environment.id,
    resources=[
        {
            "type": "memory_store",
            "memory_store_id": store.id,
            "access": "read_write",
            "instructions": "User preferences and project context. Check before starting any task.",
        }
    ],
)
```

Here `read_write` is written out even though it is the default.